**Connecting the poller to `handle_item()` in Python**

*I went looking for `run_one()` to process queued sessions after a webhook and can't find it. For a self-hosted Claude Managed Agents environment, how do claimed items get to the worker?*

No `run_one()` exists. The work poller claims items, and `handle_item()` services each one:

```python
async def drain() -> None:
    async for work in client.beta.environments.work.poller(
        environment_id=environment_id,
        environment_key=environment_key,
        block_ms=None,
        reclaim_older_than_ms=2000,
        drain=True,
        auto_stop=False,
    ):
        await client.beta.environments.work.worker(workdir="/workspace").handle_item(
            work_id=work.id,
            environment_id=environment_id,
            session_id=work.data.id,
            environment_key=environment_key,
            work_secret=work.secret,
        )
```

`client` is `anthropic.AsyncAnthropic(auth_token=environment_key)`. The session ID comes from `work.data.id`, while `work.id` identifies the work item. `reclaim_older_than_ms` re-claims items leased to a dead worker, and `work.secret` lets the worker mount memory stores. Launch `drain()` as a background task, never awaited in the HTTP handler.